A podcast show-notes script wraps its Claude API call in `except Exception` and prints "something went wrong." Its author cannot tell a mistyped model name from a dropped Wi-Fi connection. The Anthropic Python SDK raises a different exception class for each kind of failure, so each can get its own message:

```python
import anthropic

try:
    response = client.messages.create(...)
except anthropic.BadRequestError as e:
    print(f"Bad request: {e.message}")
except anthropic.AuthenticationError:
    print("Invalid API key")
except anthropic.PermissionDeniedError:
    print("API key lacks required permissions")
except anthropic.NotFoundError:
    print("Invalid model or endpoint")
except anthropic.RateLimitError:
    print("Rate limited")
except anthropic.APIConnectionError:
    print("Network error")
```

A wrong model or endpoint lands in `NotFoundError`, and the Wi-Fi drop in `APIConnectionError`. An invalid key raises `AuthenticationError`, which differs from `PermissionDeniedError`, raised when the key lacks required permissions. `BadRequestError` carries its details in `e.message`, and `RateLimitError` signals rate limiting.